Forwarding an event from Zoom Campaign SDK web content to a native iOS app, in the partner-built Zoom plugin's virtual-agent bridge example, means turning the whole event into a JSON string and sending it to `window.webkit.messageHandlers.commonMessageHandler`. The native side therefore gets text produced by `JSON.stringify(e)` rather than a JavaScript object. This job belongs to the `commonHandler`, defined as follows:

```javascript
commonHandler: { handle: function(e) { window.webkit.messageHandlers.commonMessageHandler.postMessage(JSON.stringify(e)); } }
```